`{type: "computer_toolset_20260801"}` is the whole declaration of the computer-use tool for Claude Opus 5.5. It needs no beta header, no `name` and no display size.

```json
{
  "model": "claude-opus-5-5",
  "max_tokens": 1024,
  "tools": [{"type": "computer_toolset_20260801"}],
  "messages": [{"role": "user", "content": "Open the settings window."}]
}
```

Claude Haiku 5.5 takes the same tool type. For that model, a `tools` entry of type `computer_20250124` returns a 400 on the Claude API and on Google Cloud.